# Tab and Return inside Claude Slides and Claude Design

Tab and Return handle nested content in Claude Slides and Claude Design, where objects sit inside a slide, layers sit inside an artboard, and a group holds its own objects. Tab reaches the slide, or an artboard's title, as a single stop. Return (Enter on Windows) goes into a slide, artboard, or group, or into a text box to edit it. Tab and Shift+Tab then move between things at the same level. On a slide, Tab doesn't leave the slide.